**Q: Evaluating the Swift library that lets Apple's Foundation Models talk to Claude. Is it a closed binary? Where's the repo, and under what terms?**

The source is public. `ClaudeForFoundationModels` is licensed under Apache 2.0, and its GitHub repository at https://github.com/anthropics/ClaudeForFoundationModels holds the source code, a runnable example and the issue tracker. The same URL is what you add to `Package.swift`:

```swift
dependencies: [
  .package(url: "https://github.com/anthropics/ClaudeForFoundationModels.git", from: "0.1.0")
]
```

For your evaluation, keep in mind that the package is in beta and its APIs might change. It requires Xcode 27 (beta) and iOS 27, macOS 27, visionOS 27 or watchOS 27, all of which are in beta too.